A marketplace's listing service calls the Claude API to categorize each new item and gives up if no answer arrives within three seconds. The typical call finishes well inside that window, yet items keep landing uncategorized. The caller here is a program with a cutoff, and for a machine caller with a deadline, the latency that usually matters is the whole call at a high percentile, measured against the deadline.

The `/claude-api latency-optimize` workflow adopts that default and states it as an assumption. The median, p50, is only the middle request, while p90 is the slowest 1 in 10 and p99 the slowest 1 in 100. The developer names the three-second deadline in the request or the free-text answer and picks p90 or p99 under "Which requests?". Choosing p99 requires many tasks for a reliable measurement.